**Q: My writing assignment is a mess. I figured I could hand it to the legal-writing command in Claude for Legal and get a rewritten version back. Will that work?**

A: It won't. In the law-student plugin of Anthropic's Claude for Legal repository, `/law-student:legal-writing` gives structural feedback on your writing and never rewrites it, so the revising stays with you.

If the piece is an IRAC essay (the issue, rule, analysis, conclusion pattern of legal argument), a different command grades it. `/law-student:irac-practice` assesses the essay on four things: structure, issues, rules and analysis.